For Claude models that run the preserved-thinking check on the conversation as sent, the moment to shrink a tool result or image is before it first goes into a Claude API request. Later cleanup belongs to the server-side edits, context editing and compaction. The pattern being avoided is shortening old tool results to single-line extracts in the client at the end of a phase: every thinking block after the rewritten turn becomes invalid, with no workaround that preserves them. That pattern is client-side pruning.